**Design note: why skills over MCP require more than specification text**

*Problem.* Agent skills are rich, structured instructions for agent workflows. The Skills Over MCP Working Group is chartered to define their discovery, distribution, and consumption through the Model Context Protocol (MCP). Any solution touches the protocol spec, the registry schema, SDK implementations, and client behavior. For that reason the group delivers specification extensions, reference implementations, and coordination artifacts.

*Working code and guidance.* Reference implementations in the group's scope are SDK components and reference servers, and their job is to demonstrate skill discovery and consumption patterns. Documentation is in scope too, as specification sections and guidance that cover authoring skills, discovering them, and consuming them.

*Coordination inside MCP.* Three related groups share cross-cutting concerns with this one:

- The Registry WG is the partner for skills discovery and distribution and for registry schema changes.
- The Agents IG is the partner for skill activation and for the consumption of server metadata.
- The Progressive Disclosure WG is the partner for progressive disclosure patterns.

*Coordination with external projects.* The Agent Skills spec, published at agentskills.io, is the external project that the group works with on two subjects: content format and well-known URI discovery. FastMCP and PydanticAI are also among the external projects with which it coordinates.